Amara is wrapping up a change to a property management assistant, where the maintenance specialist is now called as a tool. She knows the compromise leaves problems behind and fears that nobody will remember them in six months.

Step 4 of the skill in Anthropic's single-agent-loop-kit gives those problems a home: write them in `PLAN.md`, the kit's plan file, so they are revisited, for example at the next model upgrade. Four items belong there. The subagent still has its own prompt, owner and evals. Each call still returns a summary, which loses detail. Each call is a nested model loop that adds latency. The structured result is usually larger than the summary it replaces, and the main agent reads all of it. A model upgrade is given as one occasion for the review, not the only one.